On a busy Friday, a restaurant reservation bot built on `claude-sonnet-5-5` starts rejecting open chats with a Claude API 400 error: a thinking block "is bound to a different conversation." The developer needs those chats working tonight and can hunt for the cause later.

The immediate remedy is `"drop_block"`, a beta setting for preserved thinking that tells the API to drop thinking blocks invalidated by a change to earlier content. The request carries the header `anthropic-beta: thinking-binding-controls-2026-08-01` and this `thinking` value, with `type` set to `"adaptive"`:

```json
{
  "thinking": {
    "type": "adaptive",
    "block_binding": {
      "prefix_mismatch_behavior": "drop_block"
    }
  }
}
```

From an SDK, the developer calls the beta Messages method and passes the beta `thinking-binding-controls-2026-08-01`. If the error still asks for the header, the header didn't arrive. Dropping thinking can cost more and can affect output quality and latency.